**Q: Got `acme-labs/*` in the `repositories` list for our Claude Tag Bundle. What's the asterisk? And how would GitHub Enterprise repos show up?**

The asterisk stands for every repository that Claude's GitHub App reaches in that GitHub organization, here `acme-labs`. It is limited to what the App reaches.

In the response of Get Bundle Repositories, a beta Claude API endpoint (`GET /v1/organizations/claude_tag/bundles/{bundle_id}/repositories`), the `repositories` array lists write access, and an entry takes one of two forms: `owner/repo` for a single repository, such as `acme/api`, or `owner/*` for the organization-wide case. On a GitHub Enterprise host, the entry has `host/` in front, giving `host/owner/repo` or `host/owner/*`. Code that splits entries on `/` should therefore allow for that extra leading segment.